**Reading cumulative consumption from session events**

An application that follows a Claude Managed Agents session through its stream, or reads its events list, can learn the totals so far from a single event type. One snapshot holds the tokens used, the cost at public list rates as `list_cost`, the running time as `active_seconds`, and server tool request counts under `server_tool_use`. For sessions that have a spend cap, the `budget` is included as well. The numbers are cumulative for the whole session. In the Managed Agents beta, this snapshot event is named `session.usage`.